A finance controller has $3,000 a month for ten analysts who use Claude. To keep things fair, he plans to create a shared pot of $3,000 and cap each person at $300.

That arithmetic undoes the feature. On Claude Enterprise plans, a pooled group budget (beta) is one shared monthly amount for the group, and it isn't an equal share for each person. Setting the member monthly limit to the pooled budget divided by the number of members puts the group back on one-person limits and loses the benefit of sharing: an analyst with a heavy month stops at $300 while colleagues leave money unspent.

The member monthly limit should serve as a guard rail against unusually high use by one person. A good starting value is about three times what the group's top spender spent last month. He sets both amounts through "Edit limits" in Organization settings > Usage.